The plan on the whiteboard at a drone-mapping firm reads: "Add our key to the old workspace, and everything in it moves under our key." The developer of the firm's flight-report summarizer is about to schedule the work.

That plan misreads how a customer-managed encryption key (CMEK) behaves on Claude Platform. Data already held in a workspace stays under Anthropic's key after the customer's key is attached. A new workspace is therefore the ideal target. Whichever workspace he picks has to be one that retains data.

With a new, data-retaining workspace ready, he creates and validates the external key through the Admin API, then attaches it using the Python SDK:

```python
client = anthropic.Anthropic()

workspace = client.organization.workspaces.update(
    "<workspace-id>", external_key_id="ekey_<id>"
)
```

Here `<workspace-id>` is the new workspace's ID, which starts with `wrkspc_`. The attachment can't be undone.